**Where each customization acts in the Claude Agent SDK**

Agent behavior in the Claude Agent SDK can be adjusted at three points. To shape it while leaving the system prompt alone, a developer uses CLAUDE.md project files, Skills, hooks or permissions. To alter the instructions Claude Code hands Claude for every response, the tool is an output style. To edit the system prompt itself, there are two direct methods: writing a custom prompt string, or extending the `claude_code` preset with `append`.